Kwame maintains internal tooling for a game studio. A colleague's script sorts Claude Code task records into folders named after a value like `session-a1b2c3d4`, and Kwame is deciding whether to build a weekly report on the same value.

That value comes from `team_name`, an optional input field of the `TaskCreated` and `TaskCompleted` hooks in Claude Code. These hooks run when a task is being created and when it is being marked as completed. The field holds a session-derived team name. It is deprecated and will be removed in a future release, so new work shouldn't depend on it, and the existing script needs to change before it disappears. Since the field is optional, it can already be missing from an event.

For his report, Kwame uses inputs that aren't marked as deprecated: `session_id`, `task_id`, `task_subject`, and `teammate_name` when it is present.